# Conversion sheet: Claude SDK status errors from TypeScript to C#

Moving a Claude API client from TypeScript to .NET means renaming every error class. In TypeScript the classes are properties of `Anthropic`, and in C# they live in `Anthropic.Exceptions`. The TypeScript names in the table also exist in Python's `anthropic` package.

| HTTP status | TypeScript | C# |
| --- | --- | --- |
| 400 | `BadRequestError` | `AnthropicBadRequestException` |
| 401 | `AuthenticationError` | `AnthropicUnauthorizedException` |
| 403 | `PermissionDeniedError` | `AnthropicForbiddenException` |
| 404 | `NotFoundError` | `AnthropicNotFoundException` |
| 409 | `ConflictError` | `AnthropicConflictException` |
| 413 | `ContentTooLargeError` | `AnthropicContentTooLargeException` |
| 422 | `UnprocessableEntityError` | `AnthropicUnprocessableEntityException` |
| 429 | `RateLimitError` | `AnthropicRateLimitException` |
| 504 | `GatewayTimeoutError` | `AnthropicGatewayTimeoutException` |
| 529 | `OverloadedError` | `AnthropicOverloadedException` |
| Any 5xx | `InternalServerError` | `Anthropic5xxException` |

A mechanical rename, adding the `Anthropic` prefix and replacing `Error` with `Exception`, breaks on three rows. The 401 class says `Unauthorized`, the 403 class says `Forbidden`, and the class for all server errors is `Anthropic5xxException`. Like `InternalServerError`, that last class takes a 500, a 504, and a 529 alike.

C# also has `Anthropic4xxException`, which matches any 4xx. It solves the case of a status with no class of its own, such as 402 (`billing_error`). The TypeScript version catches `APIError` and compares `status`. The C# version catches `Anthropic4xxException` and compares `StatusCode`. Python's form is `APIStatusError` with `status_code`.

The meaning of each status survives the port unchanged. A 413, for instance, is the `request_too_large` error for a request above the endpoint's size limit. On the first-party Claude API, Cloudflare produces that response before the API servers receive the request.